**A Claude docs page just says "ZDR". Legacy or EFS?**

Read it as Legacy ZDR, unless you are inside the Enterprise Frontier Safeguards guide. Anthropic has two zero data retention arrangements for the Claude API with similar abbreviations: legacy zero data retention (Legacy ZDR) and Enterprise Frontier Safeguards (EFS ZDR). EFS ZDR is in beta. For the duration of its rollout, a bare "ZDR" anywhere in Anthropic's documentation other than the Enterprise Frontier Safeguards guide points to the legacy arrangement. So when a feature page mentions ZDR without a qualifier, that statement is about Legacy ZDR, and you should not take it as a description of EFS ZDR.